A gap of less than 10 points between the highest and lowest composite score means the scoring model has failed to separate a set of HubSpot leads. The owner should hear that directly, in wording such as: *"These leads score almost identically — your CRM has no logged emails, calls, or site visits for them, so the engagement and fit signals are all empty."* Claude is instructed to run this check ahead of displaying any ranked list. The instruction appears in the lead-triage skill of Anthropic's Small Business plugin.